Aisha, a tech lead at an outdoor-gear seller, is estimating how much code it will take to test her shopping agent, and what has to be built first. The runner that the commerce-builder plugin's `/author-commerce-evals` command builds is a few hundred lines in the project's own language, written in four parts in a set order. First comes the live executor, which drives the agent through each case and records the outcome. Second are the scorers, one function per `expected` field of a case, each run over a recorded outcome. Third is the judge, which handles `rubric` cases only. Last are replay and baseline, which re-score stored outcomes with no API access and are the mode CI runs.